`morning-plant-pulse`, the overnight production-report skill in Anthropic's Claude for Manufacturing plugin, has no approval gates, and that absence is deliberate. An approval gate is a pause where a person must agree before something is applied, sent or written. This chain is read-only and writes to no system of record, which the skill gives as the whole reason it can be scheduled. Any step that would need a gate does not belong in the chain. The reschedule proposals it produces are drafted for the scheduler and never applied.